# Choosing an identifier when querying Managed Agents spans

OpenTelemetry spans for Claude Managed Agents (beta, with names subject to change) come from the Claude SDK in your process, from the Claude API through a telemetry destination registered in the Console, and from your own code. The right attribute to group by depends on the question.

| Question | Use |
|---|---|
| What happened in this session? | `anthropic.session.id` |
| What did one agent do, in order? | `gen_ai.conversation.id` on API spans |
| How many tokens did the session use? | `gen_ai.usage.*` on the session's `anthropic.model_request` spans |

**Whole session.** `anthropic.session.id` first appears on the SDK's `anthropic.sessions.create` span, beside `gen_ai.agent.id`, `gen_ai.agent.name`, `gen_ai.request.model` and `anthropic.session.environment.id`, and recurs on later SDK and API spans. Prefer it over the trace ID in multi-agent sessions. There, a turn on another thread nests under its calling turn, but a turn started by another thread's reply has no parent request and begins a separate trace.

**One agent.** A thread is one agent's conversation: single-agent sessions have one, multi-agent sessions one per subagent. The API puts the thread ID in `gen_ai.conversation.id` on turn, model-request and tool spans, and sorting a group by start time yields a transcript. A `conversation_id` that you set yourself is unrelated and tags SDK spans only.

**Tokens.** Add up the model-request spans, and include `anthropic.session.outcome_evaluation` spans if you use outcomes. Turn spans hold no usage, so they can't cause double counting.

**Your own spans.** They join a session query when you tag them, as in this Python line:

```python
span.set_attribute("anthropic.session.id", session.id)
```

For a custom tool that you run locally, also set `gen_ai.operation.name=execute_tool`, `gen_ai.tool.name` and `gen_ai.tool.call.id` so it matches tool-runner spans. Letting `client.beta.sessions.events.tool_runner()` run the tool produces an `anthropic.custom_tool_use <name>` span with those attributes.